In a planning meeting for a parking-garage app, the product lead asks for one slide: every current Claude option for the in-app helper, cheapest first, with a note on speed. The developer has been collecting figures from scattered chat messages.

Here is the lineup by base price per million input / output tokens, with comparative latency:

1. Claude Haiku 5.5: from $0.10 / $0.50, Fastest
2. Claude Sonnet 5.6: $2 / $10, Fast
3. Claude Opus 5.6: $4 / $20, Moderate
4. Claude Fable 5.2: $8 / $40, Moderate

From Claude Sonnet 5.6 upward, each step doubles the base price. Claude Opus 5.6 and Claude Fable 5.2 share a latency rating even though their prices differ. The developer keeps the word "from" beside Claude Haiku 5.5, because those figures are starting prices. A footnote explains that the ratings compare the models with one another, while actual latency varies with prompt length, output length, and thinking effort.